**`inline-tools-2026-09-15` with the MCP connector**

`inline-tools-2026-09-15` is a beta header that lets a Messages API conversation gain a Model Context Protocol (MCP) server partway through. It is sent in addition to the MCP connector header used for pinned tool lists (fixed copies of a server's tools), which is `mcp-client-2026-09-15` or `mcp-client-2026-11-21`. In the `anthropic-beta` HTTP header, a comma separates the two names:

```
anthropic-beta: mcp-client-2026-09-15,inline-tools-2026-09-15
```